The Android Video SDK versioning reference is a file in the partner-built Zoom plugin for Claude, which lives in the GitHub repository anthropics/knowledge-work-plugins. Titled "Android Versioning and Compatibility", it takes its package evidence from one SDK archive, `zoom-video-sdk-android-2.5.0.zip`. It records the internal version of that archive as `v2.5.0 (37500)`.